SEP-2571, titled Resource Submission for Agent Coordination, is a Model Context Protocol (MCP) proposal for two methods, `resources/create` and `resources/delete`. SEP-2532, titled Resource Streaming for Binary Content Delivery, is a separate proposal for `resources/stream`. Each extends the MCP Resources primitive. The Filesystems Working Group charter makes it the group's job to reconcile proposals of this kind into one coherent design. The three method names are proposed additions.